**Allowing or denying a waiting tool call over raw HTTP**

To resolve a tool call that is waiting for approval in the Claude Managed Agents beta (`managed-agents-2026-04-01`), a client first copies the `id` from the paused `agent.tool_use`, `agent.mcp_tool_use` or `agent.custom_tool_use` event. That ID becomes `tool_use_id`, and the decision, `allow` or `deny`, becomes `result`. The two fields are POSTed to `/v1/sessions/$SESSION_ID/events` in an event of type `user.tool_confirmation`.

```json
{
  "events": [
    {
      "type": "user.tool_confirmation",
      "tool_use_id": "sevt_abc123",
      "result": "deny"
    }
  ]
}
```